The Raw Data Pipe is the self-rendered video path of the Zoom Video SDK on Windows: the app receives YUV420 frames and draws them itself. The Windows Video SDK guide in the partner-built Zoom plugin, from Anthropic's knowledge-work-plugins repository, lists five advantages for it. The pipe gives full access to raw YUV frames, and with it an app can apply custom video effects, process video for AI/ML, record to custom formats, and composite multiple streams.